Noor, a designer helping with an internal Claude Code panel, has two requests. She wants hints to look quieter than the main text, and she asks why the blue highlight behind a label stops at the last letter when she expected a stripe across the whole row.

Both answers concern the `Text` element, which a Claude Code mod uses to draw a styled string. Setting `dimColor` to `true` draws the text in gray, which suits the hints. The short highlight is expected behavior, because `backgroundColor` fills only as wide as the text.

```javascript
Text({ dimColor: true, children: ['Updated a minute ago'] })
Text({ backgroundColor: 'blue', children: ['Staging'] })
```

In this JavaScript, the first line appears gray. The second has blue behind the word `Staging` and nowhere else on its line.